Send-to-user is a tool pattern for long, asynchronous agents built on Claude Fable 5. The tool is client-side: its input is a message, your UI renders that message directly, and your code returns a simple acknowledgement as the tool result. The user sees the exact wording, and the agent's turn stays open. Claude Fable 5 rarely calls the tool unless the system prompt tells it when to do so.

```json
{
  "name": "send_to_user",
  "description": "Display a message directly to the user. Use this for progress updates, partial results, or content the user must see exactly as written before the task finishes.",
  "input_schema": {
    "type": "object",
    "properties": {
      "message": {
        "type": "string",
        "description": "The content to display to the user."
      }
    },
    "required": ["message"]
  }
}
```